Compaction on demand suits a Claude API application in any of three situations: it has to control when compaction occurs, it can't pause while a summary is being written, or it must keep recent turns and their thinking. Compaction at a token threshold suits a different goal, which is letting the API manage context inside ordinary requests. Both are beta features in which Claude summarizes older turns on the server.